Marisol, a bookkeeper at a plumbing supply company, wanted to change how the Claude app looked on her screen: the colors first, and maybe the lettering too. A coworker told her to open Appearance in Settings, but she couldn't find anything by that name and assumed her account lacked the options.

The Claude app keeps its look-and-feel controls, including Theme and Interface font, in one of two places depending on the Settings layout. In the current layout they are under Settings > Appearance. In the older Settings layout the same controls are under Settings > General. Marisol had the older layout, so General was the page she needed. To reach Settings, she logged in and clicked her initials or name in the lower left corner, then opened General and found Theme and Interface font there.